The Ambiguity field in a paging-log entry of Anthropic's On-Call Kit (anthropics/oncall-kit) says whether a page or no-page decision was borderline. It takes one of two forms. Either it reads "none", or it notes that the case was borderline, that it was resolved toward paging under the tier-ambiguity rule, and why. The template line is:

```
- Ambiguity: {{none / "borderline — resolved toward paging per the
  tier-ambiguity rule, because …"}}
```